**What are my options for looking at an existing Managed Agents session with the `ant` CLI?**

*First week with this tool. I have an ID starting with `sesn_` and nothing else.*

That ID is all you need, because it is the only argument `ant beta:sessions connect` takes. The command gives you two views of the same session:

```sh
ant beta:sessions connect sesn_011CZkZAtmR3yMPDzynEDxu7          # terminal view
ant beta:sessions connect sesn_011CZkZAtmR3yMPDzynEDxu7 --web    # Console session viewer
```

Without a flag, the session appears in your terminal, which has to be an interactive one. Adding `--web` opens the Console's session viewer in a browser instead, served from a local server on your own machine. Substitute your session's ID for the one shown above.